Claude Opus 5.5 generates output more than 30% faster than Claude Opus 5, Anthropic says. The claim concerns output generation, that is, how quickly the model produces the tokens of its response. Anthropic reported the speed gain together with lower prices for Opus 5.5: $4 per million input tokens and $20 per million output tokens, 20% less than Opus 5.